**Q: I usually pin allowed audiences on OIDC providers. Should I do that for the Claude Tag provider in Google Cloud, with or without the `https:`?**

The recommended setting is to leave allowed audiences at Google's default, which is the provider's own resource name. With the default, Google accepts that name either with or without a leading `https:`, so the spelling question goes away.

If you pin allowed audiences anyway, match the spelling carefully. Claude sends the name exactly as you entered it in Claude's admin settings when connecting the Google Cloud identity for Claude Tag. If you entered it with the leading `https:`, pin it with `https:`; if you entered it without, pin it without.